**Anything to read through during EFS bucket setup?**

Quick one. Our platform is preparing customer buckets for Anthropic's Enterprise Frontier Safeguards (EFS). Is there something concrete I can inspect?

**Answer.** Yes: customer bucket setup for a platform offering EFS comes with setup files, and your platform can review them. They belong to the same area of work as finding buckets and reusing a linked workspace.

Reviewing the files doesn't end your involvement with the bucket. Each bucket has a daily check, and when it fails, Anthropic usually emails your organization, not your customer. Tell a customer who holds that bucket so they can fix the failure in their cloud account. Don't count on the email alone; ask customers with their own bucket to confirm that new objects keep arriving.